**Q: My antibody panel is small and protein clustering in totalVI looks weak. I figure that's expected rather than a bug? Also, I hit a memory error.**

You're right about the clustering. According to the troubleshooting table in the totalVI CITE-seq reference of the scvi-tools skill in Anthropic's Bio-Research plugin, poor protein clustering caused by having few proteins is normal, because totalVI uses RNA for structure. The memory error is something to fix: the table puts it down to too many genes and recommends reducing `n_top_genes`, the number of highly variable genes kept. In the reference's `analyze_citeseq` pipeline function, `n_top_genes` defaults to 4000, so pass a smaller value there.